**Picking a summarization point: what range is allowed?**

*To test Claude's automatic summaries quickly, I planned to set the threshold to 20,000 tokens. Fine? And what applies if I omit it?*

20,000 is below the floor. In the Messages API, the trigger on a `compact_20260112` edit (threshold compaction, in beta) must be at least 50,000 input tokens. Leave the trigger out and it defaults to 150,000. Compaction begins when the request's input tokens reach the trigger value, so the earliest you can see a summary is at 50,000. This Python SDK request uses that minimum:

```python
client = anthropic.Anthropic()
messages = [{"role": "user", "content": "Help me build a website"}]

response = client.beta.messages.create(
    betas=["compact-2026-01-12"],
    model="claude-opus-5-6",
    max_tokens=16000,
    messages=messages,
    context_management={
        "edits": [
            {
                "type": "compact_20260112",
                "trigger": {"type": "input_tokens", "value": 50000},
            }
        ]
    },
)
```

A test conversation has to grow to that size before anything is summarized.